**`~/.config/mcp-inspector/secret-key`**

`~/.config/mcp-inspector/secret-key` is a key file for encrypting `secrets.json`, the file in which the MCP Inspector Docker container stores secrets when a volume is mounted on `/home/node/.mcp-inspector`. Generate it so that only its owner can read it:

```bash
mkdir -p ~/.config/mcp-inspector
(umask 077 && openssl rand -base64 32 > ~/.config/mcp-inspector/secret-key)
```

Keep the key outside the volume, outside the volume's backups and outside any repository. Encryption does not remove all exposure: secrets on disk still carry moderate risk.